**My verifier rejects any checkpoint that has more than three body lines or a signature it doesn't recognize. Being strict seems safest, right?**

That strictness will reject valid checkpoints. In the Access Transparency transparency log (beta, Compliance API), a checkpoint is a signed note whose body gives the origin, tree size and root hash, and further lines may follow the root hash. Skip the ones you don't understand when parsing. The signature still covers them, so leave them in the bytes you verify.

Signature lines have their own rule. Ignore a line when its name differs from your origin, `axt.anthropic.com/<organization UUID>`, or when you don't hold a key with its key hash. If you store keys locally, an unfamiliar `key_hash` is also the cue to re-read `GET /v1/compliance/transparency_log/keys`.